**I'm new to Claude Code plugins. How do I get Anthropic's life sciences skills onto my setup?**

There are two steps. First you add the Life Sciences Marketplace, which lives in the GitHub repository anthropics/life-sciences. Then you install each skill you want, writing its name followed by `@life-sciences`. The README's quick start gives these commands:

```bash
# Add the marketplace
/plugin marketplace add anthropics/life-sciences

# Install skills
/plugin install clinical-trial-protocol@life-sciences
/plugin install scientific-problem-selection@life-sciences
/plugin install binder-gauntlet@life-sciences
```

The first command registers the marketplace with Claude Code. Each `/plugin install` line after it installs one skill, a domain-specific workflow: here, Clinical Trial Protocol, Scientific Problem Selection and Binder Gauntlet.